The math reference of the `k12-lesson-plan-creation` skill in anthropics/k12-teacher-skills counts a standard's number domain as part of the variety a problem set must have. If the standard or the SWBAT in the plan's learning goal says rational numbers, at least one required problem uses fractions or decimals, because whole-number-only sets do not cover it. Claude is also told to state once which problem carries each structural case of the standard, exit ticket included, so that a coverage gap is visible at a glance to Claude and to the teacher.